**Could someone paste a working curl command for pulling a Claude project's tags? Also, is the version header mandatory?**

Here is the call to Get Project Tags in the Claude Admin API:

```bash
curl https://api.anthropic.com/v1/organizations/apps/projects/$CLAUDE_PROJECT_ID/tags \
    -H 'anthropic-version: 2026-10-21' \
    -H 'anthropic-beta: ce-project-tags-2026-10-09' \
    -H "Authorization: Bearer $ANTHROPIC_API_KEY"
```

Set `CLAUDE_PROJECT_ID` to the project's ID and `ANTHROPIC_API_KEY` to an organization-level Admin API key with the `read:project_tags` scope.

The `anthropic-version` header is optional for this endpoint. The `anthropic-beta: ce-project-tags-2026-10-09` header is required, and dropping it returns `404`. Your organization also needs access, since the Admin API for project tags is in beta for eligible Claude Enterprise organizations.